Aisha manages voice services for a hotel group. She wants her tool to view how a Zoom phone trunk is configured and then apply a configuration. Searching for a permission with "trunk" in its name turns up entries for listing, assigning and deleting trunks, but nothing about configuration.

The configuration endpoints use the resource name `settings`. In the SIP Connected Audio table of `granular-scopes.md`, the OAuth scope reference in the partner-built Zoom plugin for Claude, "Get SIP trunk configuration" is paired with `sip_connected_audio:read:settings`. "Assign SIP trunk configuration" is paired with `sip_connected_audio:update:settings`, whose action is `update` even though the endpoint says "Assign". Both scopes, the permission strings her app requests, are listed in two forms:

```
sip_connected_audio:read:settings:admin
sip_connected_audio:read:settings:master
sip_connected_audio:update:settings:admin
sip_connected_audio:update:settings:master
```